`ncr-writeup`, a skill in Anthropic's Claude for Manufacturing plugin, sets the suspect scope of a nonconformance by reasoning outward from the suspected cause and asking what that mechanism could touch. One setup with no intervening tool change makes the whole run on that setup suspect. One material lot makes every part from that lot suspect, which may span several work orders and several weeks. A genuinely one-off event, such as a dropped part or a single mis-load, affects only that part.